An idea for improving the Anthropic Go SDK has been sitting in the notes of a developer who builds a subtitle cleanup tool on the Claude API. She would like to check whether the library already does what she wants, read how it's implemented, and then tell the maintainers.

Each step has an address. The package documentation is at `pkg.go.dev/github.com/anthropics/anthropic-sdk-go/v2`, and the full list of request options is under `pkg.go.dev/github.com/anthropics/anthropic-sdk-go/v2/option`. The SDK's code is in the GitHub repository `github.com/anthropics/anthropic-sdk-go`.

If the gap is real, she opens an issue at `github.com/anthropics/anthropic-sdk-go/issues`. Issues there are open for questions, bugs and suggestions, so a feature idea is as welcome as a defect report. The package documentation address ends in `/v2`, matching the module path of major version 2, while the repository address has no such suffix.